The Claude Code VS Code extension supports voice dictation, so prompts can be spoken there as well as in the CLI. The account requirement is the same as in the CLI: you must authenticate with a claude.ai account. Dictation is not available in VS Code Remote sessions, including SSH, Dev Containers, and Codespaces. In those sessions the microphone is on your local machine while the extension runs on the remote host.